The `revoked_connection_ids` list comes back from a successful call to `https://auth.claude.com/v1/oauth/revoke` in the Sign in with Claude beta and identifies the sign-in connection (the lasting app-to-account link) that ended:

```json
{
  "revoked_connection_ids": ["ocon_01HV9Z"]
}
```

When it is empty, the request unlinked nothing. Either the connection had possibly ended already, or the token might not satisfy the sign-in revocation rules. If the link could still be active, the developer unlinks it in the Claude Console or has the user unlink on claude.ai.